Marta runs internal tooling at a logistics company. This morning her team shipped a new build of their pull request review helper, and engineers say it is worse than last week's. Her first idea is to find the old files and upload them again.

The Update Plugin endpoint of the Claude Plugins API makes that unnecessary. `POST /v1/organizations/plugins/{plugin_id}` changes which stored version of an organization-owned Plugin is served to members. Marta names last week's version in `served_version_id`, and members get it again. No new version is created.

The call also pins the served version, so later uploads through the API are stored without changing what is served. Pinning cannot currently be undone, through the API or in claude.ai. The Plugins API is for Claude Enterprise organizations only. Claude Platform (Claude Console) organizations and organizations with HIPAA readiness enabled cannot use it.